The roadmap shown by the tres-onboarding skill, in the TRES Finance plugin for Claude Code, describes steps 3 to 5 as follows. Step 3, Validate Balances, cross-checks TRES balances against on-chain sources. Step 4, Reconciliation, reviews and resolves any balance gaps. Step 5, Cost Basis, configures and runs cost basis calculation. They come after wallet upload and data collection.